**What `/deploy` does when a nested `deploy` skill also exists**

In Claude Code, `/deploy` runs the `deploy` skill at the repository root even if a subdirectory has its own skill of that name in `apps/web/.claude/skills/`, known as a nested skill. The command does one more thing. Claude Code lists the directory-qualified variants, such as `/apps/web:deploy`, for Claude and instructs it to invoke the variant whose directory holds the files it's working on. The nested skill therefore still applies to work inside `apps/web/`, although the user typed only the short name.